A hosted MCP server built with the MCP Python SDK turns away requests that are addressed to a hostname it doesn't list. To be accepted, the public hostname goes in the list twice, as the SDK's deployment guide advises: once plain, and once ending in `:*`, which stands for any port number. The setting for this list is `allowed_hosts`:

```python
security = TransportSecuritySettings(
    allowed_hosts=["rooms.example.com", "rooms.example.com:*"],
)
```

It checks the name that a request was sent to; control over who may call the tools remains with sign-in.